**Q: Odd one: I read a Claude Tag channel through Terraform and `environment_id` came back starting with `ccpool_` instead of `env_`. Is something broken?**

Nothing is broken, since both prefixes are valid. In the `anthropic_beta_claude_tag_slack_channel` data source of the Anthropic Terraform provider, `settings.environment_id` is a read-only string that holds one of two kinds of identifier:

- A value starting with `env_` is the environment that Claude's sessions run in.
- A value starting with `ccpool_` is the identifier of a self-hosted runner pool.

Your value names a self-hosted runner pool. The nearest settings level that sets `environment_id` decides it, and with `include_inherited = true` the `sources.environment_id` attribute names the level that the value comes from.